**Describe tools in the Adobe Customer Journey Analytics plugin**

The Adobe Customer Journey Analytics plugin for Claude has seven describe tools, meaning tools whose names start with `describe_`. They open the tool list on the plugin's Claude marketplace page, in this order:

```
describe_Cja
describe_Dimension
describe_Metric
describe_Project
describe_Audience
describe_Segment
describe_Calculated_Metric
```

The last name separates "Calculated" and "Metric" with an underscore.